# Personal Finance in Claude: What It Can and Can't Do

Anthropic's beta feature Personal Finance in Claude works with a user's connected bank and card accounts. Its abilities and its limits fall on two sides of one rule: access is read-only, so the feature can view account information without being able to act on the money.

| Action | Possible? | Detail |
|---|---|---|
| Total spending | Yes | It can add up spending across accounts. |
| Flag duplicates | Yes | It can point to charges that hit twice. |
| Notice rising bills | Yes | It can point to a bill that has crept up. |
| Chart spending | Yes | It can build a spending chart. |
| Lay out due dates | Yes | It can build a calendar of what's due. |
| Move money | No | Read-only access rules this out. |
| Manage money | No | Read-only access rules this out. |
| Invest money | No | Read-only access rules this out. |

A second comparison concerns who does what when an account is linked. The user handles the sign-in, logging in to the bank personally. Claude has no part in the credentials: it neither requests the bank password nor sees it. Ending the link is also the user's choice, since an account can be unlinked at any time.

Taken together, the "yes" rows all involve calculating, pointing out, or displaying information. The "no" rows are the three things Anthropic says Personal Finance can't do with the money itself.